**`helm install` for the MCP tunnel chart sits there for a while before returning. Is it stuck? Also, afterwards I can't find any setup Job.**

Both are expected when you deploy MCP tunnels on Claude Platform (research preview) with programmatic access. In Anthropic's Helm chart, version 2.1.0, the setup component is the piece that authenticates through Workload Identity Federation, fetches the tunnel token, generates a CA and server certificate, and registers the CA with Anthropic. It runs as a Helm pre-install hook Job, so `helm install` blocks until that Job completes. Once it succeeds, Helm removes the Job automatically, which is why you don't see it later. If the install ends with a hook error, look into the setup component's authentication.